**Who decides how often an MCP event stream sends keepalives**

Thirty seconds is the recommended default keepalive interval when a client expresses no preference on a Model Context Protocol push stream, according to SEP-3415, the Events extension proposal created 2026-10-05. A client may propose something else when it sends `events/stream`, but the server has the final say. It honors the proposal within its limits, such as its CPU budget for idle streams, and clamps it otherwise. Heartbeats go out only once that much time has elapsed with no other message. Both the suggestion and the binding grant on each `notifications/events/active` are millisecond values named `heartbeatMs`.